**Worked example: staffing a fulfillment center with Fountain's agents**

Anthropic's case study on Fountain, a frontline workforce management platform, reports that one major logistics customer fully staffed a new fulfillment center in under 72 hours using Fountain's Claude-powered agents. The same job previously took over a week.

*The size of the change.* A week is 168 hours, and 72 hours is three days. Because the earlier duration was over a week and the new one was under three days, the customer saved more than four days, and the new duration was less than half of the old one.

*The capabilities on the platform.* The case study does not break the 72 hours into steps, but it describes what Claude does within Fountain. Fountain Copilot, the orchestration agent, lets users set up, operate, optimize and support frontline operations in natural language while Claude coordinates actions across specialized agents. Automated candidate screening, also powered by Claude, reviews applications, matches criteria and routes candidates by fit. Chief Product Officer Salim Jernite said: "Claude enables real-time candidate screening, automated document generation, and sentiment analysis at a scale that wasn't possible before."

*The figures listed alongside it.* The case study gives three other workflow results for Fountain with Claude: a 50% reduction in manual screening effort, 30–40% time savings on onboarding workflows, and a 2x increase in candidate conversion rates with AI-enabled workflows.

*Speed inside Fountain.* Jernite reported an acceleration in Fountain's own product development as well. With AI tools like Claude Code, he said, his team can launch production-ready features in days instead of weeks.